Marta runs operations at a small design studio. Yesterday she invited a freelancer to the studio's Anthropic organization, and this morning the project fell through. The freelancer has not accepted yet, and Marta wants the offer withdrawn from a script.

The Claude API has an endpoint for this job: Delete Invite, found among the beta organization endpoints of the API reference. Its route is `DELETE /v1/organizations/invites/{invite_id}`, and its purpose is to delete a pending invite. An invite is pending while it is still outstanding, which matches Marta's case. She puts the ID of the freelancer's invite in place of `{invite_id}` and sends the request.

```
DELETE /v1/organizations/invites/invite_015gWxCN9Hfg2QhZwTK7Mdeu
```

The response carries `"type": "invite_deleted"` along with the ID of the invite that was removed.